Pasting the markdown status table into chat after each round of a Claude eval hill-climb is unnecessary when the full report viewer is available. The viewer already presents the identical table, lets the user sort it, and keeps the diff drawer a click away. The `/claude-api hillclimb` loop therefore gives a link in the table's place. This substitution holds for the full viewer only, and the link goes to the Summary tab at `report.html#tab=summary`.